Shortening an old tool result, altering the bytes of an earlier image, rewriting a value in `tool_use.input`, or changing spacing inside a text block each modifies history already sent to the Claude API. Claude Mythos 5.2, Opus 5.5+ and the other preserved-thinking models require replayed thinking blocks to match that history, so each of these changes invalidates the blocks that follow it. Only explicitly ignored differences, such as JSON key order, are exempt; anything else registers as an edit in the preserved-thinking conversation check.